Fish market prices go stale within a day, so a seafood wholesaler's Go bot uploads a fresh PDF report to Claude and wants to log when each one will lapse.

The Claude API's Files API supports an expiry set at upload time. In the Claude API Go SDK, the developer passes `ExpiresInSeconds` to `client.Files.Upload`, using `anthropic.Int(86400)` for one day, and reads `ID` and `ExpiresAt` from the returned metadata.

```go
report, err := os.Open("report.pdf")
if err != nil {
    log.Fatal(err)
}
defer report.Close()

temporary, err := client.Files.Upload(ctx, anthropic.FileUploadParams{
    File:             anthropic.File(report, "report.pdf", "application/pdf"),
    ExpiresInSeconds: anthropic.Int(86400),
})
if err != nil {
    log.Fatal(err)
}
fmt.Println(temporary.ID, temporary.ExpiresAt)
```

No beta header is needed, and SDK 1.65.0 or later is required. The expiry is fixed once set and doesn't guarantee deletion.